While adding a Claude coding helper to an internal PHP dashboard, a developer pastes in a Claude Managed Agents (beta) snippet from a colleague. It works on the colleague's machine but not in the dashboard project, which is locked to an older library release. The snippet contains builder calls like these:

```php
use Anthropic\Beta\Agents\BetaManagedAgentsAutoPolicy;
use Anthropic\Beta\Agents\BetaManagedAgentsWebFetchToolConfigParams;

$policy = BetaManagedAgentsAutoPolicy::with();
$fetch = BetaManagedAgentsWebFetchToolConfigParams::with(enabled: false);
```

The installed version of the Anthropic PHP SDK is the thing to check. The static `::with()` methods build typed parameter objects, and calling them without a `type:` argument needs SDK 1.0.0 or later. Earlier versions require a `type:` argument on most `::with()` calls.

Moving the dashboard's `anthropic-ai/sdk` Composer package to 1.0.0 or newer meets the snippet's version requirement. A project that stays on an earlier release has to supply `type:` on most of those calls.